**Q: Setting up desktop control on Claude Opus 4.7 for the first time. I read that computer use needs no beta header anymore, so do I skip it?**

Keep the header, because that statement doesn't cover your model. The version that works without a beta header is the `computer_toolset_20260801` toolset, and Claude Opus 4.7 doesn't support computer use through it. Claude Opus 4.7 offers computer use only through the `computer_20251124` tool version, and that version requires a beta header. The same restriction holds for Claude Opus 4.6, Claude Sonnet 4.6 and Claude Opus 4.5. On any of those four models, declare `computer_20251124` and send the beta header that goes with it. To use the toolset instead, move to a model that accepts it, such as Claude Opus 5.5 on the Claude API.